`next_page` is a top-level field, alongside `data`, in the Claude API's Get Skill Usage response (`GET /v1/organizations/analytics/skills`, Claude Enterprise plan, `read:analytics` scope). The endpoint uses cursor-based pagination, and this field holds an opaque cursor for the next page of results. When there are no more results, its value is null.

```json
{
  "data": [],
  "next_page": null
}
```